**Q: I've been litigating for twenty years but I'm short on time. I gather the `/matter-intake` skill works out the initial case theory for me from the facts I give it?**

No. The `/matter-intake` skill, in the litigation-legal plugin of Anthropic's claude-for-legal repository, does not decide a matter's initial theory. It captures what the user says and does not invent one. The intake asks for a one-paragraph theory covering our story, their story, the pivot fact and an initial posture of `fight`, `settle`, `investigate` or `wait`, and those answers come from counsel. In the `matter.md` template, the paragraph carries an `SME VERIFY` flag that calls the theory at intake a working hypothesis, to be confirmed with outside counsel before any filing or material communication that assumes that framing.